An event-planning assistant written in Java needs two upgrades. Claude should use the tools on a venue partner's server, and stale tool output should be cleared from long planning chats. The developer searches `com.anthropic.models.messages` for suitable classes and finds none.

Both upgrades are beta features in the Claude API Java SDK. The MCP connector links Claude to an MCP server, and context editing applies strategies such as `BetaClearToolUses20250919Edit` to the conversation. Their types are in `com.anthropic.models.beta.messages`, the package that goes with `client.beta().messages()`.

```java
import com.anthropic.models.beta.messages.BetaContextManagementConfig;
import com.anthropic.models.beta.messages.BetaMcpToolset;
import com.anthropic.models.beta.messages.BetaRequestMcpServerUrlDefinition;
import com.anthropic.models.beta.messages.MessageCreateParams;
```

The venue server is wired in with `.addMcpServer(...)` plus `.addTool(BetaMcpToolset.builder().mcpServerName(...).build())`. Context editing is set through `.contextManagement(...)`, which takes a `BetaContextManagementConfig`. `MessageCreateParams` must be the beta-package version, since the non-beta package has a class of the same name.